"What If the Odds-Maker Built This" is a plugin listed in the Claude marketplace on claude.com. It was made by Lex from SigmaStudioz. The listing gives its developer tier as Verified. In the Claude marketplace, Verified plugins are those that come from developers whose identity Anthropic has verified.